**Code review: paging through RBAC Groups in Python**

The submitted script uses Python and the `requests` library to collect every RBAC (role-based access control) Group that has Claude Code managed settings. It calls the Claude Code Managed Settings API, a beta limited to Claude Enterprise organizations.

```python
import os, requests

URL = "https://api.anthropic.com/v1/organizations/claude_code/managed_settings/rbac_groups"
HEADERS = {
    "anthropic-version": "2026-10-21",
    "anthropic-beta": "ce-claude-code-managed-settings-2026-10-06",
    "Authorization": f"Bearer {os.environ['ANTHROPIC_API_KEY']}",
}

groups = requests.get(URL, headers=HEADERS, params={"limit": 500}).json()["data"]
```

**Comment 1.** A `limit` of 500 is out of range. The parameter runs from `1` to `100` and falls back to `20` when omitted.

**Comment 2.** The body has two fields, `data` and `next_page`, and the script reads only `data`, the array of `BetaClaudeCodeRBACGroupManagedSettingsSummary` objects. It needs to pass `next_page` back as the `page` parameter until the token is null.

**Comment 3.** Once the script paginates, it must handle `409`. That status means the precedence order shifted between pages, and the required response is to start over at page one.

Revised version:

```python
def list_groups():
    groups, params = [], {"limit": 100}
    while True:
        r = requests.get(URL, headers=HEADERS, params=params)
        if r.status_code == 409:
            groups, params = [], {"limit": 100}
            continue
        r.raise_for_status()
        body = r.json()
        groups.extend(body["data"])
        if body["next_page"] is None:
            return groups
        params = {"limit": 100, "page": body["next_page"]}
```

The `409` branch clears the collected groups and drops the token. Each item returned has `type`, `rbac_group_id`, `rbac_group_status`, `created_at` and `updated_at`, in order from highest precedence to lowest.